**Our other Anthropic organization has HIPAA readiness on, so I assume the new Claude Platform on AWS org inherits it. If it doesn't, I'll enable it and roll back later if a feature is missing. Sound right?**

Both assumptions are wrong. HIPAA readiness doesn't carry over from another Anthropic organization, so the Claude Platform on AWS organization has to enable it separately. There is also no rollback: the configuration is permanent once enabled, and an administrator can't disable it. It applies to the whole organization.

Do the feature check first. Before you enable it, go through Anthropic's feature eligibility table and its description of what HIPAA readiness does not cover.